**My Helm upgrade of self-hosted Claude Managed Agents failed overnight. I assumed the migration log would be there in the morning, but it's gone. What happened?**

That log isn't guaranteed to stay around on Kubernetes. The database migration runs as a Job, and its log can disappear when the Job stops retrying. During an upgrade or a rollback, the time to read it is while `helm upgrade` is still waiting.

To see it again after a failed upgrade, rerun `helm upgrade`, since the migration is safe to repeat. While Helm waits, print the log, with `$server` set to the name of your server's Deployment:

```bash
kubectl -n cma-server logs job/$server-migrate
```